Most scans from a town archive's remote server show up fine in its research assistant, but the oldest maps, stored as TIFF files, come back as a line of text. So do the tiny thumbnails.

The assistant runs `claude-opus-5-6` through the MCP connector, the Messages API beta for calling remote Model Context Protocol (MCP) servers, with the correct `mcp-client-2026-11-21` header. Here the files themselves are the likely cause. The API can leave out an image that is animated, very small, or in a format other than JPEG, PNG, GIF, or WebP. It can also omit images that are too large or too numerous. The fix belongs on the server: have the tool return still images in one of the four formats, at a moderate size, a few per call. Any omitted image is replaced by a `text` block, so check `type` before decoding.